Two conditions trip the same check when you test an Amazon S3 bucket for Enterprise Frontier Safeguards (in beta) in the Claude Console: a bucket name already taken in some other AWS account, and prior use of part of your setup by a different Anthropic organization. Even an organization that has been deleted may figure in, through its storage destinations. In **Test setup**, this failure shows a message starting "Another organization's External Storage".